# Request trace: an MCP connector server joins at request 3

This trace follows a project-planning assistant that gains an issue tracker's tools partway through a conversation. It relies on two betas, `inline-tools-2026-09-15` and `mcp-client-2026-09-15`. The second is available on the Claude API and on Claude Models on Google Cloud (Anthropic managed).

**Requests 1 and 2.** The client sends its own `tools` array. That array will be repeated unchanged on every request that follows.

**Request 3.** The user asks about open issues. The client appends one `role: "system"` message with a `tool_addition` block. The block's `tool` has the form `{"type": "tool_definition", "definition": {...}}`. For an ordinary tool, `definition` would hold the full entry of name, description and `input_schema`. With `mcp-client-2026-09-15` added, it can be an `mcp_toolset` instead. Connection details do not go in the message; they stay in `mcp_servers`. The client has no need for `mcp-client-2025-11-20`, since the newer header takes its place and includes it.

**Response 3.** The API fetched the server's tool list, so the response opens with an `mcp_tool_listing` block, one for each server fetched. A single server means a single such block, and `content[0]` is that listing instead of the model's output. The display code skips it.

**Request 4.** The client replays the assistant message from response 3 exactly as it came, listing block included. Because the history now carries that block, the request keeps the `mcp-client-2026-09-15` header. The API reuses the stored list and does not ask the server again.

**Request 5 onward.** The same holds for as long as the listing block is among the messages sent: the message stays intact and the header stays on.